**Coordinator updates replace the agent list**

A coordinator update in Claude Managed Agents on Amazon Bedrock (beta) overwrites the coordinator's list of agents. To name one agent's new version, send the whole list rather than just the changed entry. Leave the `version` value (`Version` in C# and Go) in place on all the other entries, since an entry sent without one moves to the latest version of its agent.